**Same host or remote host: how a worker finds the server**

Consider two workers for one self-hosted Claude Managed Agents server that was started with the quickstart stack. The first runs on a separate VM. It connects through the TLS proxy placed in front of the server, so its server address is the proxy's `https` address. The second runs on the machine that hosts the stack, and it connects to `http://127.0.0.1:8400`. Whichever case matches your workers gives the address that you pass as `-base-url` to the admin CLI command `cma-server-admin bootstrap`.